**Q: If my company's mod and a developer's mod both react to the same tool call in Claude Code, which goes first, and can I change that?**

Mods are plugins that run code inside Claude Code. Claude Code fires an event at set points, such as before a tool runs, and passes it to each mod in turn. A directory mod that counts as your organization's runs before users' mods by default.

To choose the position, list the mod's id in managed settings: `prependPlugins` runs it before users' mods, and `appendPlugins` runs it after them. The id is the plugin's name, `@`, and the marketplace's name:

```json
{
  "prependPlugins": ["acme-guard@acme-tools", "sec-default@builtin"]
}
```

Including `sec-default@builtin` in `prependPlugins` keeps the built-in guard, Claude Code's own policy mod.